Ingrid organizes internal learning sessions at an engineering firm and is previewing Anthropic's Eval-Driven Agent Development workshop. She wants to show colleagues how the slide-making agent changes from its first version to its last, and she needs to find where each version is written down.

The workshop iterates its Claude Managed Agent in rounds, and each round's agent has its own YAML definition under `resources/agents/`. The starting point is:

```
resources/agents/00-naive.agent.yaml
```

This file is the baseline agent. Files numbered 01 to 04 in the same folder define the agent for each round.

The rounds exist because the workshop's method is to build an eval, a set of test tasks with graders, and then iterate the agent against it to see what the eval reveals. Ingrid can open the files in numerical order, from 00 to 04, to follow that sequence.